**How Agent Proxy re-signs AWS CLI and SDK requests**

Agent Proxy handles request signing for a Claude Tag custom connector of type **AWS SigV4**. Claude can call the AWS endpoint with `curl`, an AWS SDK, or the AWS CLI. Because the sandbox where Claude's session runs has no real AWS credentials, a CLI or SDK signs its request with placeholder values. Agent Proxy strips that signature and re-signs with the stored credential before the request leaves for AWS.